# Design Note: Long-Running Work on an MCP Server

**Context.** We are building a report-generation server on the Model Context Protocol (MCP), specification 2026-07-28. Reports take a long time, sometimes need more input, and produce updates along the way.

**Mapping needs to message patterns.** MCP supports three patterns, and each covers one need:

- Starting a report uses Request and Response, in which the client sends a request and the server returns a result or an error.
- Asking for a missing detail uses Multi Round-Trip Requests (MRTR), the pattern for a server that requires additional client input, such as elicitation, to complete a request.
- Delivering updates uses Subscribe and Notify, in which the client subscribes to a stream of server notifications that are sent as they occur.

**Decision 1: reports have explicit identifiers.** A report in progress is state that spans several requests. MCP requires such state, including long-running tasks and application-level handles, to be referenced by an explicit identifier that the client passes on each request. Every later request about a report will therefore name it.

**Decision 2: subscription state belongs to the request.** A long-lived request like `subscriptions/listen` remains request/response, and its response is an open stream of notifications. Its state is scoped to that request, so we store subscription data per request and never per connection.

**Decision 3: no connection affinity.** Servers SHOULD NOT require a client to reuse the same connection or process for related operations, so a report started on one connection can be referenced from another by its identifier. Servers SHOULD also be prepared for requests associated with multiple tasks, threads or conversations, and the report store will hold many reports at once.